**Get RBAC Role (Claude API, beta)**

Get RBAC Role is a Claude API endpoint that retrieves a single RBAC (role-based access control) Role by its ID. The request uses the GET method and places the role's ID at the end of the path:

```
GET /v1/organizations/rbac_roles/{rbac_role_id}
```

This endpoint is part of the RBAC Roles API, which is available to Claude Enterprise organizations only. It is one of the beta organization endpoints of the Claude API.